**Q: We've started making lots of things with Claude and I can't tell which ones deserve ongoing care. Does the Claude Code team have a quick test?**

It asks one question before Claude builds an artifact (anything Claude makes for you): "How long will this artifact remain relevant?" According to Kevin Martin's December 16, 2026 article on the team's use of Artifacts, the answer sorts it into one of two kinds. A living artifact, one a team depends on, needs an owner and upkeep. The Claude Code team often delegates that upkeep to Claude through a routine, which is a task Claude runs on a schedule. An ephemeral artifact, which nobody will open next week, doesn't need that level of attention.